An internal auditor at a public retailer, working on SOX 404 compliance, has found a control that did not operate as intended. He must decide how to classify the failure, choose which items to examine next, and document the work. The audit-support skill in the Finance plugin for Claude is meant for this. It supports SOX 404 compliance with control testing methodology, sample selection and documentation standards. Its stated uses include generating testing workpapers, selecting audit samples and classifying control deficiencies, which correspond to his three tasks. It is one of eight skills in the plugin. The plugin's listing cautions that all outputs should be reviewed by qualified financial professionals before use in reporting or filings, so his classification and workpapers go through that review.